Before a maintenance window, an engineer at a bike-sharing company tried to silence Anthropic's alerts by updating the subscription with an empty list of event types. The alerts kept coming.

That's how updates work for organization webhook endpoints, the URLs where Anthropic sends events about your organization (beta on the Claude API). In an update, `enabled_events` replaces the entire list, so adding one type means sending the old types too. An empty list is the exception: it clears nothing, and the endpoint keeps the types it had.

To stop deliveries, delete the endpoint or disable it through the Admin API:

```http
POST /v1/organizations/webhooks/{webhook_endpoint_id}
anthropic-beta: webhooks-2026-10-07

{"state": "disabled"}
```

Anthropic skips events for a disabled endpoint and doesn't send them later, so check your keys and buckets after turning it back on.